**Showing an organization-wide message in Claude Desktop**

An organization on a third-party (3P) deployment that wants a dismissible notice in Claude Desktop, as a dialog or as a start-screen card, got a setting for it on 2026-11-10. A closed notice reappears when its `id` is changed, or when the wording is changed on a notice lacking an `id`. The setting, introduced in v5.1231.0, is `organizationAnnouncement`, and it belongs in a device profile only after every device has been updated.